**Models that strip earlier thinking blocks**

Some Claude models do not keep earlier thinking by default. This group is every model other than Claude Opus 4.5 and later Opus models, Claude Sonnet 4.6 and later Sonnet models, Claude Haiku 5.5, and the Claude Fable and Claude Mythos models. On a model in this group, adding user content that is not a tool result has two effects on a Claude API request: the prompt cache is invalidated, and all previous thinking blocks are stripped from context.